**`couldn't confirm it was saved as your default` (Claude Code)**

A Claude Code notice ending `couldn't confirm it was saved as your default (~/.claude/settings.json is still being written)` appears after a model pick when the write to your user settings file hadn't finished after three seconds. The write continues in the background, so the default may still be saved. To be sure, check which model your next session starts on, or run `/model <name>` again.